**Three caching questions with one place to look**

How is caching turned on for Claude API requests? How long does a cache last? How does a developer diagnose what the cache is doing? Lifetime matters in a chat product where a person waits between turns, since Anthropic advises counting the gaps between requests before picking a cache duration. All three subjects (setup, lifetimes, diagnostics) are covered in the Claude Platform's prompt caching documentation at platform.claude.com/docs/en/build-with-claude/prompt-caching.